**Q: oncall-kit incident statuses: which ones count as open?**

Two of the four. The states apply if your channel runs the lifecycle sweep, a scheduled routine in Anthropic's oncall-kit that periodically checks each open incident for signs it has been abandoned. In such a channel, an incident carries one of these states:

- `active`: open
- `stale`: open
- `mitigated`: closed, with the fix in and still being watched
- `resolved`: closed and done

Note that `mitigated` counts as closed even though watching continues, while `stale` counts as open. Closing and reopening incidents is reserved for humans; the Claude on-call agent does neither.